Terraform support for Claude Platform lets a team manage the platform's resources through Terraform. Resources that already exist are not excluded, since importing them is supported. One point needs attention during setup: credentials are not uniform across resources. The credentials that Terraform needs depend on the kind of Claude Platform resource being managed.